Weekly usage of 91% across a global workforce, with 1,200+ Claude Enterprise users, is what one professional services firm reported after giving Claude to its entire staff. The figures come from Quantium, an AI and data analytics company headquartered in Australia. Justin Spratt, Executive, AI Partnerships at the firm, told Anthropic in a Q&A: "We've rolled Claude Enterprise out to all our 1,200 employees, with 91% weekly usage."